**Q: I pulled down the chart's defaults for an MCP tunnel and I'm not sure which keys I actually have to fill in. We're using Workload Identity Federation.**

A programmatic-access install of the Anthropic Helm chart for MCP tunnels (research preview on Claude Platform) needs three things in `values.yaml`. Put your federation rule's ID, which starts with `fdrl_`, in `api.wif.federationRuleId`. Put your organization ID in `api.wif.organizationId`. Then list each upstream MCP server as its own entry under `gateway.config.routes`.

```yaml
api:
  wif:
    federationRuleId: "fdrl_..."
    organizationId: "00000000-0000-0000-0000-000000000000"

gateway:
  config:
    routes:
      search: http://search-mcp.internal:8080
```

If the tunnel is in a non-default workspace, also set `api.wif.workspaceId` and make the rule's service account a member of that workspace.